Mei edits a trade newsletter and drafts replies to contributors with Claude. The picker at the bottom of the pane shows several models as usual, yet her message comes back saying that the chosen one isn't available.

In Claude for Outlook, on Foundry direct and on LLM gateways that use `gateway_api_format: anthropic`, the model menu can appear while the selected model fails. The 400, 401, 403, and 404 errors start with the same words as when the menu is missing. They lack two additions, though: the sentence saying Outlook needs Opus 4.7 or later or Sonnet 5 or later, and the Learn more link. If the menu holds more than one model, the 404 error ends with "or choose another in the model menu."

Mei can handle this herself by opening the model menu and choosing another model.